**What options do I have for pinning users of my Claude Code marketplace to a particular plugin version?**

There are three, depending on what you want fixed:

- **The plugin's source**: on a marketplace entry whose source is `github`, `url`, or `git-subdir`, set `ref` to a branch or tag and `sha` to a commit.
- **The catalog itself**: have users append `#<ref>` to the add command, so they get that branch or tag of the marketplace:

```
/plugin marketplace add your-org/your-marketplace#stable
```

- **Dependencies**: publish tags in the form `<plugin>--v<version>`. When another plugin depends on yours with a version range, that range resolves against those tags.